The TikTok Ads by Markifact plugin, listed in the Claude marketplace, relies on Markifact's TikTok Ads MCP to do its work. According to Markifact's listing, that MCP builds TikTok campaigns and ad groups, along with both video ads and image ads. It also manages budgets, statuses and targeting. Markifact states one condition that covers all of these actions: every change waits for the user's approval.